**Is there a per-tool way to narrow `web_search` and `web_fetch` in Claude Managed Agents, separate from the environment's network mode?**

There is. In Claude Managed Agents (beta), set `allowed_domains` or `blocked_domains` on the tool's entry in the agent toolset to restrict `web_search` or `web_fetch` further. These settings belong to the tool entry, not to the environment's `networking` field. They matter most in two setups where the environment does not limit these tools at all: cloud environments with `unrestricted` networking, and self-hosted environments. A cloud environment with `limited` networking already applies `allowed_hosts` to both tools, and the domain settings restrict them beyond that. Java and PHP spell the fields `allowedDomains` and `blockedDomains`, while C# and Go use `AllowedDomains` and `BlockedDomains`.